# Glossary: Coordinator, Thread, Report and Related Terms in Claude Managed Agents

The terms below describe multiagent sessions in Claude Managed Agents, a beta feature of Claude Platform.

**Coordinator.** The agent that delegates work to other agents within one session and combines what they send back.

**Subagent.** An agent that receives delegated work from the coordinator.

**Container.** The environment where the session's agents run. There is one per multiagent session: the coordinator and every subagent use the same container and the same filesystem.

**Thread.** The context-isolated event stream in which a single agent runs. Conversation history belongs to the thread, so sharing a filesystem does not mean sharing context. A thread's model, system prompt, tools, MCP servers and skills all come from the config of the agent running in it. Several threads can run in parallel inside the one container.

**Persistence.** The property that a thread keeps its turns. When the coordinator returns to a subagent that it called earlier and sends a follow-up, that subagent still holds its prior conversation.

**Fresh context window.** What each delegated piece of work begins with, in its own thread.

**Report.** The subagent's result, and the only part of its work that returns to the coordinator. A subagent may read a long stack of material, yet the coordinator's context grows only by the report, which is why it stays small.

**Beta header.** The value `managed-agents-2026-04-01`. The SDK adds it automatically to all `client.beta.agents.*` and `client.beta.sessions.*` calls, and multiagent sessions require no second header on top of it.